`client.Beta.Agents.New` and `client.Beta.Sessions.New` are the two calls in the minimal Claude Managed Agents flow for the Anthropic Go SDK. The first creates an agent, a reusable and versioned object. The second starts a session that references that agent and an environment created earlier. Each call returns a result plus an `err` value, and both errors must be checked.

```go
agent, err := client.Beta.Agents.New(ctx, anthropic.BetaAgentNewParams{
    Name:  "Coding Assistant",
    Model: anthropic.BetaManagedAgentsModelConfigParams{ID: "claude-opus-5-6"},
})
if err != nil {
    panic(err)
}

session, err := client.Beta.Sessions.New(ctx, anthropic.BetaSessionNewParams{
    Agent:         anthropic.BetaSessionNewParamsAgentUnion{OfString: anthropic.String(agent.ID)},
    EnvironmentID: environment.ID,
})
if err != nil {
    panic(err)
}
fmt.Println(session.ID)
```